**I'd like to post a link to a Claude Code session, but I don't want my name on it. Can I remove it, and where is that setting?**

Your display name appears on a shared Claude Code cloud session or Remote Control session, and on a Max, Ultra or Pro plan you can hide it. On claude.ai, go to **Settings > Privacy** (https://claude.ai/settings/data-privacy-controls), click **Manage** next to **Shared Code sessions**, and turn off the **Show your name** toggle. The same place holds the **Require repository access to view your shared sessions** toggle for those plans. It is off by default, and turning it on limits the cloud sessions you share to people who have access to each session's private repositories.